Build the Owner's revocation list by subtraction when an install leaves a Claude Enterprise MCP tunnel. Start from the departing install's certificate authority (CA) fingerprints. Strike those recorded for a remaining install or added Docker Compose host, then strike any new CA that one of them has yet to move to. A mistake breaks requests at once on an install still using that CA, until you replace it or an Owner adds it back. The Owner matches and revokes what is left under **Certificates**.